**Questions and answers on state Medicaid manuals in the STATES.md checklist**

These answers reflect the notes in `STATES.md`, the state policy scrape checklist kept by the fraud-detection skill in the anthropics/healthcare repository.

*Does every state have a provider manual?*
No. Oregon has none, and its policy is found in the OAR Chapter 410 divisions, published as HTML. Oklahoma relies on OAC 317 Chapter 30, about 85 per-specialty HTML Parts, and adds a Provider Billing Manual PDF. Kentucky combines 907 KAR regulations in HTML with Provider Type Summary PDFs.

*Are the manuals always PDFs?*
Maine's are not: the roughly 55 Chapter II sections of the MaineCare Benefits Manual (10-144 CMR Ch.101) are all DOCX. Arkansas uses DOCX for each program's Section II and shares Sections I and III. Montana has about 36 HTML manuals, which `sitemap.xml` enumerates. In Rhode Island the Physician, Pharmacy and Home Health manuals are HTML-only, alongside versioned PDFs.

*Where is laboratory policy?*
Often it has no document of its own. The checklist finds no standalone lab manual, rule or chapter in Utah, New Mexico, Nebraska, Montana, Vermont or DC. Oregon places lab inside OAR Division 130 Medical-Surgical, and South Carolina places it inside the Physicians manual.

*Does an accessible manual set cover everything?*
Not in New Hampshire, whose MMIS portal has Volume I and 30 Volume II per-type PDFs but lacks a standalone Physician, DME or Pharmacy manual. Hawaii's Med-QUEST fee-for-service (FFS) Provider Manual comes in 21 per-chapter PDFs, yet it is residual because the state is mostly managed care.